Once a person approves a request in the Claude Platform OAuth beta, `auth.claude.com` sends the browser back to the app's `redirect_uri`, and the app has two checks to run. First, the returned `state` must be the same one the app submitted. Second, the issuer must be there and must read `https://identity.anthropic.com/users`, even though the endpoints sit on another host; that parameter is `iss`. The remaining query parameter is what the app exchanges at `https://auth.claude.com/v1/oauth/token`: the authorization code, named `code`.